**PostToolUse hooks in Cowork cloud sessions**

A PostToolUse hook lost two abilities in Cowork cloud sessions with Claude Code 2.1.321, released November 9, 2026. It can no longer replace the answer to AskUserQuestion, and it can no longer replace the plan in the result of ExitPlanMode. In both cases Claude reads the originals. The change was stated for Cowork cloud sessions.